**If the Inference hooks circuit breaker trips overnight and our server comes back by itself, are we stuck until someone logs in?**

Not necessarily, because the breaker in Inference hooks (Claude Enterprise) can reset without anyone acting. Beginning 3 minutes after the trip, Anthropic probes your AI security server with a background test request, at most about once per minute. No user's request is involved in the probe.

Any valid verdict counts as recovery, whether it is allow or deny: the breaker resets and enforcement resumes. If the server doesn't return a valid verdict, the breaker remains tripped and Anthropic keeps probing. This automatic recovery runs only as long as nobody has changed an Inference hooks setting since the trip.